**How do I restrict a Managed Agents worker so it can look things up but not edit files?**

Use an allowlist. In Claude Managed Agents (beta), turn off every tool in the `agent_toolset_20260401` toolset through `default_config`, then switch on the tools you want by name in `configs`. With the Python SDK, pass this to `client.beta.agents.create(...)`:

```python
tools=[{
    "type": "agent_toolset_20260401",
    "default_config": {"enabled": False, "permission_policy": {"type": "auto"}},
    "configs": [{"name": n, "enabled": True} for n in ("read", "glob", "grep", "web_fetch", "web_search")],
}]
```

Because `"enabled": False` is the default, only the five named tools are available: `read`, `glob`, `grep`, `web_fetch` and `web_search`. That set makes a read-only researcher that can work with files in the container and with the web.